When a caption fails to appear in a stock-photo agency's upload tool, nobody can tell which photographer's upload triggered the failing call to Claude. The tool makes only Messages API requests, and its developer wants a fix that survives a later change of cloud or model.

OpenTelemetry tracing fits. It is a vendor-neutral standard in which a trace records one request end to end and each step is a span. Each Claude request can appear inside the application's own traces, linked to the user or feature that sent it.

Messages API tracing works with any model on every supported platform:

- Claude API
- Amazon Bedrock
- Amazon Bedrock (bedrock-runtime)
- Claude Platform on AWS
- Claude Models on Google Cloud (Anthropic managed)
- Claude Models on Google Cloud (Google managed)
- Microsoft Foundry

Span delivery is best effort, so the traces help with debugging but are not a complete record of API usage.